Every morning, the first visitor to a museum's audio-guide app waits noticeably longer for an exhibit summary than later visitors do. The developer also rebuilds the JSON layout for each gallery, and those requests keep feeling slow.

The app uses structured outputs in the Claude API (`output_config.format`), which hold Claude's reply to a JSON schema. A new schema has a one-time compilation cost, paid as latency on its first request. Requests that follow with the same schema use a 24-hour cache, so one fixed schema shared by all galleries benefits from that cache, while each new variant is compiled afresh.

Claude Opus 5.6 and Claude Sonnet 5.6 can compile the same JSON output schema again on a later request. Compiling often can return a 429 or 529 error, so the app should handle both statuses.